`BadRequestError`, the SDK error for a 400, can follow a `user.custom_tool_result` in Claude Managed Agents (beta) when the answer comes after the server archived the call's thread. The client logs `error.message` and continues its loop, and errors of other types propagate. TypeScript tests `error instanceof Anthropic.BadRequestError` inside a `catch`. Python:

```python
try:
    client.beta.sessions.events.send(
        session.id,
        events=[{
            "type": "user.custom_tool_result",
            "custom_tool_use_id": event.id,
            "content": [{"type": "text", "text": result}],
        }],
    )
except anthropic.BadRequestError as error:
    print(f"Answer to {event.name} refused: {error.message}")
```